List-then-tail is the reconnect pattern for a Claude Managed Agents session in the Go SDK. After a client reconnects mid-session, it pages through the session's past events with `client.Beta.Sessions.Events.ListAutoPaging` and records their IDs. It then reads live events from the stream returned by `client.Beta.Sessions.Events.StreamEvents`, which it opened before listing, and ignores every event whose ID was recorded. A tool call in the history that is still marked `ask`, with no confirmation and no result, needs an answer from the reconnecting client as well.

```go
for history.Next() {
    seenEventIDs[history.Current().ID] = struct{}{}
}
// then, inside the live loop:
if _, seen := seenEventIDs[event.ID]; seen {
    continue
}
```